Inductive Bio's ADMET models predict the chemical and pharmacokinetic properties that determine whether a molecule can become a viable drug, according to the company's listing in the Claude marketplace. The five letters of the acronym ADMET stand for absorption, distribution, metabolism, excretion, and toxicity, which is the ground that these prediction models cover.